Task budgets launched in beta on Claude Opus 4.7 on April 16, 2026. A task budget is an advisory token budget for a full agentic loop, covering thinking, tool calls, tool results, and output. Claude Opus 4.7 sees a running countdown, which it uses to prioritize work and finish gracefully as the budget is consumed. Requests must include the `task-budgets-2026-03-13` beta header.